**Named AWS profile with Bedrock: must I enter `~/.aws` as the config directory?**

*Our developers already use the AWS CLI, so Claude Desktop on 3P will use a named profile for Amazon Bedrock. I figured I need to fill in every path field, including the config directory. Correct?*

No. Fill in **AWS config directory** only when your AWS files are somewhere other than `~/.aws`. For a named profile, the Bedrock credentials card needs these entries:

- **Credential kind**: **Cloud vendor profile**
- **AWS region**: for example, `us-west-2`
- **AWS profile name**: for example, `claude-desktop`

**AWS CLI path** is optional, as are **Bedrock base URL** and **Bedrock service tier**. Remember the device prerequisites for this approach: AWS CLI v2 must be installed, and the named profile must be defined in each device's AWS config file.